**`defer_loading` needs a non-deferred tool beside it**

`defer_loading: true` is a Claude API tool setting that holds a tool out of Claude's context until a message or tool search result refers to it. A request that uses the setting should also declare at least one tool that isn't deferred. If every tool is deferred, the request can get a 400 error, and that error names `defer_loading`.